**Proving to the boss that it ran**

With her manager watching over a video call, a developer at a real-estate listings site sends a first request to Claude and gets back a tidy apartment description. The manager asks to see that call counted somewhere. She opens the Usage page in the Claude Console, and it shows nothing.

She doesn't need to resend the request or redo her setup. With Claude Models on Google Cloud (Anthropic managed), usage data can take a few minutes to appear in the Claude Console, so a Usage page with no data right after the first API call can simply reflect that delay.

The practical move is to continue the demo, let a few minutes pass, and open the Usage page again before the call ends.